# Code review: a Python reminder helper for a Claude tool loop

This helper adds a turn-scoped system message to a Messages API conversation with Claude Opus 5.6. Such a message uses `clear_at: "next_user_message"` (beta header `mid-conversation-system-clear-at-2026-08-21`) and is *cleared*, meaning no longer shown to the model, once a later user message exists.

```python
def add_round(messages, first_result, second_result, reminder):
    messages = [m for m in messages if m.get("clear_at") != "next_user_message"]
    messages.append({"role": "user", "content": [first_result]})
    messages.append({
        "role": "system",
        "clear_at": "next_user_message",
        "content": [{"type": "text", "text": reminder,
                     "cache_control": {"type": "ephemeral"}}],
    })
    messages.append({"role": "user", "content": [second_result]})
    return messages
```

**The filter deletes history.** Cleared messages remain part of the conversation and have to go back verbatim. Dropping one, altering when it clears, or regenerating it with a new timestamp or token count are all edits. On models with preserved thinking, each later thinking block then fails the prefix check, and a 400 error is possible.

**The breakpoint is in a forbidden spot.** The API rejects it with `cache_control is not permitted on a turn-scoped system message (clear_at: 'next_user_message')`. Cache keys never include a cleared message, so this breakpoint could never match. The last block of the preceding user turn is the right location.

**The tool results are split.** A `user` message directly after the reminder returns a 400 error, since an `assistant` turn must separate them. One user message should hold the whole round's results, followed by the reminder.

```python
def add_round(messages, first_result, second_result, reminder):
    last = {**second_result, "cache_control": {"type": "ephemeral"}}
    messages.append({"role": "user", "content": [first_result, last]})
    messages.append({"role": "system", "clear_at": "next_user_message",
                     "content": reminder})
    return messages
```

Future changes should keep this message plain. Non-text blocks produce `a turn-scoped system message supports text blocks only`, and `output_config` produces `output_config is not permitted on a turn-scoped system message`, both ending in `(clear_at: 'next_user_message')`.